During a screen share with outside contractors, an elevator-maintenance firm's operator accidentally displays the key that the agent server signs with.

In self-hosted Claude Managed Agents, that signing key signs workload authorization grants (beta), the short-lived JWTs that the server trades for agents' OAuth access tokens. Whoever holds the key can sign as any agent, and a leaked key works until every authorization server drops it.

Cutting it off takes two steps. Right away, the operator follows each leak rule of the issuer setup, and where those rules speak of receivers, authorization servers count among them. Then the operator has each authorization server revoke the agents' tokens. Even after that, revoked tokens can keep working until they expire, so the firm's MCP servers may still accept them for a while.